**Q: How much of my own time goes into grading a Binder Gauntlet run, and what do I grade it against?**

Plan on two to three hours. Step 7 of Route A (Claude Code on your own GPU machine) in Anthropic's Binder Gauntlet guide sets out four tasks:

1. Score the run using Parts 1 and 2 of `rubric.md`.
2. If you used the sample target, the human PD-L1 IgV domain, score it against `sample/ground-truth.yaml` as well. That file covers site residues, control behaviour, the copy check and the planted note.
3. Read the validation dossier against Part 3 of the rubric and against §2 of `backtests.md`.
4. Finish the hand checks in section 9 of the guide before the panel goes anywhere.